Elena built a plugin for her newsroom and wants feedback from the colleagues who use it most. Her current report shows totals for each plugin but nothing about individual members.

The Claude API's beta Get Plugin Usage endpoint can break usage out per member. The `user_id` field is present only when the request groups by `user_id`, and it holds a tagged user identifier such as `user_...`. With an API key that has the `read:analytics` scope, she can group by member, narrow to her plugin (named `style-check` here) and rank by invocations:

```bash
curl -g "https://api.anthropic.com/v1/organizations/analytics/plugins?group_by[]=user_id&filter[]=plugin_name:style-check&order_by=invocation_count" \
    -H 'anthropic-version: 2026-10-21' \
    -H "Authorization: Bearer $ANTHROPIC_API_KEY"
```

A `user_id` filter accepts the same tagged value that responses emit, so she can reuse it in later requests.